**Q: The Code tab keeps telling me to sign in again. I assumed every "Sign in again" message comes from Claude Code itself, so why can't I match it to the authentication errors?**

Some of them don't come from Claude Code. `Sign in again to continue` on a card in the Code tab, and `Sign in again to use Claude Code` in a banner in the Code tab, are wrapper and IDE errors. Those are printed by the program that launches Claude Code, and they are the one exception to the rule that Claude Code's errors and recovery commands apply across the CLI, the Desktop app and cloud sessions.

Check the wording closely, because `Authentication required · Sign in again to continue` is different. That longer message is a Claude Code authentication error.